Caching behaves the same with or without fallback credit. The Claude Platform beta, which lowers the price of cached tokens when a refused request is retried on a fallback model, affects billing only. A credited retry reports fewer `cache_creation_input_tokens` and more `cache_read_input_tokens` in `usage`, yet the cache on the fallback model is still written. The next turn sent to that model can therefore read from it.